A shell script on a 3D-printing workshop's server asks Claude Opus 5.6 about snapshots saved to disk. Today it runs an encoder, captures the long string in a variable and splices it into the request, which makes the script awkward to read.

The `ant` CLI does that encoding itself. An `@` prefix in front of a file path auto-encodes a binary file as base64, so the YAML given to `ant messages create` names the local image in `data`:

```bash
ant messages create <<'YAML'
model: claude-opus-5-6
max_tokens: 1024
messages:
  - role: user
    content:
      - type: image
        source:
          type: base64
          media_type: image/jpeg
          data: "@./vision-example.jpg"
      - type: text
        text: What is in the above image?
YAML
```

The image's `source` still declares `type: base64` and a `media_type`. The Messages API supports `image/jpeg`, `image/png`, `image/gif` and `image/webp`.